Progress notifications stay tied to the initial request's lifecycle in the Model Context Protocol (MCP) proposal SEP-1686 (created 2025-10-20). They reference tokens associated with an in-progress operation, and although "operation" was not formally defined, it was understood to be bounded by a request/response pair. Returning task metadata in a synchronous response would have stretched that meaning to tasks outliving the pair, so the proposal used a creation notification instead. Future task-based progress can be associated through the `modelcontextprotocol.io/related-task` metadata key. SEP-1686 is a historical record of experimental tasks in the `2025-11-25` specification.